**Q: Is there a way to hook my Evernote account up to Claude?**

Yes. The Claude marketplace has an Evernote plugin at claude.com/marketplace/plugins/evernote, with an "Add to Claude" button on the page. It connects Evernote to Claude so that you can search, edit and organize your notes, create new ones, and bring the knowledge stored in Evernote into your conversations. The connection runs through the Evernote MCP server, which links your Evernote account to your AI tools. The listing sums up the plugin in one sentence: "Connect Evernote to search, edit, and organize your notes, create new ones, and bring your knowledge into every conversation."